# How to write a prompt for a computer use task

These steps apply to the Claude API's computer use tool (`computer_toolset_20260801`), through which a supported model such as Claude Opus 5.5 views screenshots of a desktop and requests mouse and keyboard actions that your application carries out.

**1. Define the task tightly.** Give a well-defined goal and explicit instructions for every step. When the task or UI interaction repeats, add example screenshots and tool calls from successful outcomes. Issues that keep recurring, and tasks that you know about in advance, deserve explicit tips in the system prompt.

**2. Require verification.** Models running computer use, Claude Opus 5.5 among them, sometimes proceed as though an action worked without checking the result. This instruction prevents that:

```text
After each step, take a screenshot and carefully evaluate if you have achieved the right outcome. State in one sentence what the screenshot shows and whether the step succeeded. If it didn't, try again. Only when you confirm a step was executed correctly should you move on to the next one.
```

**3. Say how batches should end.** A batch action is a group of computer calls issued in a single turn. If each one should close with a fresh view of the display, put that in the system prompt:

```text
End each group of actions with a screenshot so you can verify the result before continuing.
```

**4. Order the content blocks.** When a user turn includes both an instruction and a screenshot, the instruction text goes first in the `content` array and the image follows. Click accuracy improves when the target has been described before the image is processed.